**A colleague said /explore-data suggests what to group by, and that it favors categories with roughly 3 to 50 values. Did she get that right?**

She did. Working from the column profile, the /explore-data skill in the data plugin of anthropics/knowledge-work-plugins recommends the best dimension columns for slicing data, defined as categorical columns with reasonable cardinality, 3-50 values. Its recommendations cover four other things as well: key metric columns, meaning numeric columns with meaningful distributions; time columns suitable for trend analysis; natural groupings or hierarchies apparent in the data; and potential join keys that link to other tables, such as ID columns and foreign keys.